**Polling the wrong object for a new build's scan**

A script that fetches a Claude Enterprise plugin to see how a new upload or a waiting version scanned may be reading about something else: the plugin object's scan belongs to the served version alone. A waiting version, one stored but held for its scan, can also lose its wait. That happens when a Plugins API request to set the served version succeeds, or when an API upload gets served, after which someone must choose the held version. The call that returns the right `content_scan` is `GET /v1/organizations/plugins/{plugin_id}/versions/{version}`.